Tomás, a network engineer at a medical lab, requires that shell commands run by Claude Code stay isolated and connect only to a locked list of hosts. He is about to tell his manager that nothing started by Claude Code can now reach an unapproved site.

That claim would be wrong, because Claude Code's Bash sandboxing isn't a security boundary. Requiring it in managed settings limits which hosts sandboxed shell commands connect to, but it leaves gaps. Hooks, local MCP servers, and mods run outside the sandbox. By default, developers can also exclude commands from it.

Other managed settings address some of this: the `allowManagedHooksOnly` key restricts hooks and mods that developers and their plugins add, and managed MCP configuration controls which servers load. For anything else that runs on a developer's computer, Tomás uses the lab's device management and firewall tools.